A new finance hire at a veterinary group inherits an analytics account full of tables she has never seen. She doesn't know where invoices are stored, how they connect to customers, or what values a status column holds.

The CorralData connector for Claude has seven tools for exploring schemas and tables:

```
search_tables
list_tables
list_schemas
describe_table
describe_tables
get_relationships
get_column_values
```

As their names indicate, `list_schemas` and `list_tables` show what exists, and `search_tables` looks for a table. `describe_table` covers one table and `describe_tables` several. `get_relationships` addresses how data is linked, and `get_column_values` returns the values in a column. Because the connector, listed in the Claude marketplace, works through natural language via AskCorral, she can ask Claude her questions about the invoice data in ordinary words.